For an interior-design app, a developer wants users to send room photos plus a long furniture catalog and get styling advice back. A colleague also hopes the model could return a redecorated picture.

Claude Sonnet 4.6 covers the first wish and not the second. It accepts text and images as input, and its output is text only. The photos and catalog share a context window of 1M tokens, and a reply on the synchronous Messages API can run to 128K tokens.

Those two limits need not decide the model choice within the current lineup. Claude Fable 5.2, Claude Opus 5.6, Claude Sonnet 5.6 and Claude Haiku 5.5 each have the same 1M-token context window and the same 128K synchronous max output as legacy Claude Sonnet 4.6. A later move to any of them leaves both token ceilings unchanged.